storefront-mcp-server is a component of Anthropic's `anthropics/commerce-agents` repository on GitHub, found at `shopping-agent/managed-agents/storefront-mcp-server/`. It is the MCP server that a hosted shopping agent calls when that agent runs on the Managed Agents API (beta), where the platform runs the agent loop and holds the session. The server exposes the storefront tools over a `StorefrontBackend`, the layer that connects to your systems. By default it serves the mock storefront from the repository's retail example.